Questions about storage, keys, Transcripts, or Safety Cases from a customer using Claude on Google Cloud's Agent Platform should go to the customer's Anthropic account team. The reason is that the general documentation on these topics is written about the Claude Console. This advice applies to anyone setting up the beta Enterprise Frontier Safeguards (EFS) offering on Agent Platform.